A volunteer who runs a community garden signed up for Claude's Free plan two weeks ago and made a planting schedule as a sheet. She wants to paste one web address into the members' newsletter so that everybody can open it.

What fits is sharing the artifact with "Anyone with the link," which Claude offers on the Free, Pro, Max, Ultra, Team and Enterprise plans. The Free plan has two conditions: link sharing works only for docs, slides and sheets, and the account must be at least 30 days old. Her sheet qualifies, but her account doesn't yet, so she has to wait until it reaches 30 days.

Other audiences depend on the plan. Sharing with everyone in an organization, or with specific people in it, is for Team and Enterprise plans. Sharing with groups is for Enterprise plans only.